**Q: Before I write types for it, what does a successful activity summary response look like?**

A 200 from Get Activity Summaries (`GET /v1/organizations/analytics/summaries`, Claude Enterprise) is a JSON object with two keys: `data`, an array of per-day summary objects, and `next_page`. Each object holds `starting_at` and `ending_at`, `assigned_seat_count` and `pending_invite_count`, and daily, weekly and monthly active-user counts and adoption rates. Per-product counts follow under the prefixes `cowork_`, `chat_cowork_unified_`, `chat_`, `claude_code_`, `claude_design_`, `claude_tag_`, `office_agent_` (Claude in Office) and `science_` (Claude Science). The Cowork counts are plain numbers, while all other per-product counts are optional, may be null and may be omitted. Seat, invite and adoption-rate fields are null when the response is scoped to an RBAC group.